Attachments and files are the subject of three tool names, `list_record_attachments`, `set_record_attachment` and `upload_temporary_file`, on the Claude marketplace listing of an accounting plugin. Preferences are the subject of another three, named for discovering, reading and setting them: `discover_preferences`, `read_preferences` and `set_preferences`. Both groups belong to QuickStart, which its listing describes as "AI-powered accounting".